**On Google Cloud there are apparently two ways to get Claude. Does the text editor tool depend on which one we pick? And what about Bedrock or Microsoft?**

Either Google option works. The text editor tool, which lets Claude view and modify files, is stable on Claude Models on Google Cloud in both the Anthropic managed and the Google managed form. It is also stable on these platforms:

- Claude API
- Amazon Bedrock
- Amazon Bedrock (bedrock-runtime)
- Claude Platform on AWS
- Microsoft Foundry

All seven carry the same stable status. The tool is client-side, so whichever platform serves the model, your code runs the file commands in your environment.